**Known limits compared with avoidable mistakes in ASM output**

Allotrope Simple Model (ASM) output can fall short in two different ways under the instrument-data-to-allotrope skill, which belongs to the bio-research plugin in Anthropic's knowledge-work-plugins repository. Some gaps come with the fallback parser, and others are errors that the skill tells Claude to avoid.

**Limits of the fallback parser**

The skill's Tier 2 flexible parser is for instruments that the allotropy library doesn't support. It matches column names fuzzily, takes units from headers and takes metadata from the file structure. Three limits are stated for it: the ASM structure it produces is simplified, it does not include full traceability, and it does not generate a `calculated-data-aggregate-document`, the ASM block for derived values.

**Mistakes with a stated correction**

| Topic | Mistake | Correct approach |
|---|---|---|
| Manifest | Written as an object | A URL string |
| Detection type | Lowercase, as in "absorbance" | Capitalized, as in "Absorbance" |
| Emission | "emission wavelength setting" | "detector wavelength setting" |
| Measurements | All in one document | Grouped by well or sample location |
| Procedure metadata | Missing | All device settings extracted per measurement |

The first three rows concern how a value or field name is written. The last two concern how the data is organized and how complete it is: plate data should be grouped by well or sample location, and every measurement should carry all of its device settings.